Default-deny egress is the rule for outbound traffic from a Claude Tag channel session's sandbox in an Anthropic-hosted environment. The sandbox, the isolated compute where a Slack thread's work runs, can reach a host only when one of three allow layers covers it: the allowed websites set on a credential, the allowed domains that apply to the channel, or the network access setting of the environment that the sessions run on. GitHub API requests and git operations are the exception, because they leave through a dedicated GitHub proxy instead.